**Minimum setup for partial agent text from a Claude Managed Agents session in Go? I've got a `strings.Builder` ready to glue the chunks together.**

You can drop the builder, because the Anthropic Go SDK assembles the pieces for you. The feature is called live previews, and the pieces are deltas, partial updates to an agent message. Two things are required. Open the event stream with `EventDeltas` set to include `"agent.message"`, and declare an accumulator of type `anthropic.BetaManagedAgentsEventAccumulator`.

```go
stream := client.Beta.Sessions.Events.StreamEvents(ctx, session.ID, anthropic.BetaSessionEventStreamParams{
    EventDeltas: []anthropic.BetaManagedAgentsDeltaType{"agent.message"},
})
defer stream.Close()

var acc anthropic.BetaManagedAgentsEventAccumulator
```

Inside the stream loop, call `acc.Accumulate(event)` on every event. When an `event_delta` arrives, `acc.AgentMessageText(event.EventID)` returns the text so far.